Accept edits is a Claude Code permission mode, meaning a setting for what Claude may run without asking. It lets three kinds of action go ahead unprompted: reads, file edits, and common file system bash commands. The mode is intended for iterating on code. Because edits are made without an approval step, the user reviews the resulting code after the fact.